A release engineer at a real-estate firm is preparing an iPhone app that offers live video walkthroughs of homes. Since the team added Zoom's Video SDK, the project either refuses to build or fails when it runs, and the errors point at the binary rather than at app logic.

Build and runtime binary issues are one of the areas in the Zoom plugin's iOS troubleshooting guide, which sits in the plugin's Video SDK skill in Anthropic's `knowledge-work-plugins` GitHub repository. The guide gives two steps. First, confirm the framework embedding and signing setup, which is how the framework is included in the app and signed. Second, reconcile the architecture slices, the processor architectures a binary is built for, with the deployment target requirements, meaning the OS version the app targets. The engineer checks embedding and signing, then lines up architectures and deployment targets.